**Q: My understanding is that the catalog-listings skill wants finished copy, not suggestions or outlines. Correct?**

Correct. In Anthropic's anthropics/commerce-agents repository, this merchant agent skill tells Claude to propose the finished title or description, "approvable unchanged," so the operator can accept it without rewriting. The copy should say three things: what the item is, who it is for, and what the listing record shows is notable about it. The skill also restricts how strongly the copy may speak. A strong claim is made only where an attribute in the record backs it, and a superlative with nothing behind it is left out.